**Q: Our plugin shows `served_version_pinned` as false. What's the risk if I push a test build to it as a new version?**

Members would most likely get it. In the Claude Enterprise Plugins API, a plugin that is not pinned (not held to a chosen version) normally serves a new version as soon as the upload is stored. With content scanning on, there is a second risk: members can lose the plugin.

The create-version response may arrive before the scan finishes, so it can contain:

```json
"content_scan": { "status": "processing", "assessment": null, "reason": null }
```

A pinned plugin behaves differently and stores the upload without serving it. Pinning cannot be undone through the API or in claude.ai, so weigh that before choosing it.